Medication dosing blocks make use of web search when a Claude API application offers it, for example through the web search tool. These `<medical_guidance>` system prompt snippets direct Claude to locate the label of the children's medicine, then check it against an official copy such as DailyMed, and only afterward state a dose. Developers should expect the lookup to add latency and search costs. In the Claude Sonnet 5.6 version the instruction begins "For a medicine that wasn't prescribed," so the search step applies only to medicines a doctor didn't prescribe.